The React Spectrum (S2) plugin in the Claude marketplace offers six tools for browsing the documentation of Adobe's React Spectrum component library. Its listing gives their names in this order:

- `list_s2_pages`
- `get_s2_page_info`
- `get_s2_page`
- `search_s2_icons`
- `search_s2_illustrations`
- `get_style_macro_property_values`

Together they cover listing and reading pages, searching icons and illustrations, and looking up styling token values.